A cooking school wants sharper video, a blurred background and a custom visual effect in its online classes. Their developer, Sione, wonders whether he can simply switch all three on for every participant.

The Zoom plugin's guide to the Zoom Video SDK for Web, in Anthropic's knowledge-work-plugins repository, says to check feature support before using a feature. Each of the three has a matching check on `stream`, the object from `client.getMediaStream()`:

```javascript
// HD Video
if (stream.isSupportHDVideo()) {
  await stream.startVideo({ hd: true });
}

// Virtual Background
if (stream.isSupportVirtualBackground()) {
  await stream.updateVirtualBackgroundImage('blur');
}

// Video Processor
if (stream.isSupportVideoProcessor()) {
  const processor = await stream.createProcessor(params);
  await stream.addProcessor(processor);
}
```

The custom effect uses a processor, which takes two steps once the check passes: `createProcessor(params)` builds it, and `addProcessor(processor)` adds it to the stream.